Picture a machine whose environment holds both AWS access keys and an Amazon Bedrock API key (a bearer token). An SDK client for Claude in Amazon Bedrock (`bedrock-mantle`) has to pick one. If the code supplied credentials while creating the client, those are used. If not, the bearer token wins over the AWS credential chain, where `AWS_ACCESS_KEY_ID`, `AWS_SECRET_ACCESS_KEY`, and `AWS_SESSION_TOKEN` belong. In Java, the environment counts only after a call to `BedrockMantleBackend.fromEnv()`. The variable that carries the higher-priority token is `AWS_BEARER_TOKEN_BEDROCK`.